# Questions and answers on the inventory-planner skill's data handling

These answers concern the inventory-planner skill in Anthropic's Small Business plugin.

**What does the skill check before doing any math?**
It runs five data quality checks and reports what they find: negative stock; items with sales and no stock record, or stock and no sales record; duplicate SKUs with different names; a history window shorter than 28 days; and zero-sales stretches that coincide with zero stock.

**Why flag negative stock?**
Negative stock is real in most systems, according to the skill, and it means that the count is wrong.

**What is the problem with a short history?**
With fewer than 28 days of data, the 28-day velocity (the rate at which an item sells) will not be reliable, and Claude is told to say so.

**Do days with no sales show that demand has dropped?**
They do not when stock was also zero. The skill treats those stretches as stockouts, not demand, and points to its reference file `velocity_and_reorder.md` for more.

**If NetSuite already holds reorder points, does the skill follow them?**
It uses them as context and not as truth. NetSuite is the skill's ERP path for the top end, and its item records carry cost, preferred vendor, lead time and reorder points that someone has already set. Those reorder points are frequently years stale, and the skill regards pointing out where its computed number diverges from the stored one as useful.

**Can one Shopify call return stock for several products?**
The skill says that `get-inventory-levels` takes one `productId` per call, so it loops through the products that the run needs.